**What defaults do the tunnel troubleshooting commands assume?**

*We sync our Claude Enterprise MCP tunnel with Argo CD under a custom name, and a second team uses Docker Compose. Can we paste commands as written?*

Adjust them first. Unless a step states otherwise, Helm commands use `values.yaml` and the name `mcp-tunnel`, and Docker Compose commands are run inside the install's deployment directory.

Since your install has another name, put that name wherever `mcp-tunnel` appears, in every step and command, including those on linked pages.

For Argo CD, use its own instructions where they exist, such as those for a sync that fails at setup, and follow the Helm instructions everywhere else. Installs done with `kubectl apply`, Kustomize included, fall back to the Helm instructions in the same way.